Hundreds of component types, brand rules that apply conditionally across business units, and highly custom CMS architectures once meant heavy manual support. Anthropic's customer story reports that agentic automation can now reach such enterprise environments. It also says the scale of what's possible grew rapidly as reasoning improved with Claude Opus 4.6 and 4.7. "The better the model's reasoning, the more complex the tasks we can automate," said Doug Tallmadge, CEO of Gradial, who observed that previously infeasible workloads had become possible.